A sales operations analyst at a lender wants each lead's record to show whether the applicant got live help on the loan form, for how long, and from whom. The Form Completion Assistant use case in the partner-built Zoom plugin for Claude (in anthropics/knowledge-work-plugins) shows how to log this to Salesforce. Co-browsing here means that a support agent views the customer's form through the Zoom Cobrowse SDK and guides them through it.

The example function takes a lead ID and a `sessionData` object, then updates four custom fields on the lead:

```javascript
async function logFormAssistance(leadId, sessionData) {
  await salesforce.leads.update(leadId, {
    Form_Assistance_Date__c: new Date(),
    Assistance_Duration__c: sessionData.duration,
    Form_Completed__c: sessionData.completed,
    Agent_Id__c: sessionData.agentId
  });
}
```

These fields hold the date of the assistance, its duration, whether the form was completed, and the ID of the agent who helped.